On his first day deploying a document summarizer to a cloud environment, an operations engineer sees it crash. The exception has no HTTP status and is the library's most general type, so he wonders where to look.

The Anthropic C# SDK throws a plain `AnthropicException`, with an actionable message, for client-side configuration problems. The typical case is a platform client, such as the ones for Bedrock or Vertex, that can't resolve a region, a workspace or credentials. The engineer should read the message and correct his own configuration accordingly. Where a family of failures deserves its own type, the SDK uses a feature-specific subclass such as `WorkloadIdentityException`. Because these subclasses derive from `AnthropicException`, a clause that catches the base type handles them too, and a narrower clause placed before it can single them out.